**Q: Several people will type into the same document at once in my Zoom App. I figured plain SDK messages would be the recommended route for that. Right?**

Not for concurrent editing. The Collaborative Apps guide in the Zoom plugin, from Anthropic's knowledge-work-plugins repository, reserves SDK messaging for simple state such as counters and toggles. For simultaneous editing of text and drawings it recommends CRDT sync, the pattern it labels conflict-free. That approach is built on Y.js plus WebRTC, and the guide lists text editors and whiteboards as its best fit. The trade-off is effort: CRDT sync is rated high complexity, the highest of the guide's three patterns, above server relay at medium and SDK messaging at low.